**`PowerShell started no program` with a single `.exe`**

`PowerShell started no program` in a Claude Code hook error shows that PowerShell printed a quoted `command`. For one `.exe` at a path without `$`, drop the inner quotes and switch to exec form: the program goes in `command` and its arguments in `args`, with `"args": []` when there are none. Also add `"onFailure": "block"` (Claude Code v2.1.295 or later). Without it, the call can proceed when the program fails, is missing, or times out.

```json
{
  "type": "command",
  "command": "C:\\Tools\\guard.exe",
  "args": [],
  "onFailure": "block"
}
```